Fatima builds the setup dashboard for an e-learning company. After someone switches on a workload identity federation rule for a workspace, she wants a confirmation line showing the workspace's name, the time and who did it.

The reply from the Claude API's Add Federation Rule Workspace endpoint (`POST /v1/organizations/federation_rules/{federation_rule_id}/workspaces`, beta organization API) has what she needs. A 200 response is a `BetaFederationRuleWorkspace` object, with this example shape:

```json
{
  "created_at": "2024-10-30T23:58:27.427722Z",
  "created_by_actor_id": "created_by_actor_id",
  "federation_rule_id": "federation_rule_id",
  "type": "federation_rule_workspace",
  "workspace_id": "workspace_id",
  "workspace_name": "workspace_name"
}
```

She reads `workspace_name`, `created_at` and `created_by_actor_id` for her line. The `type` value is `"federation_rule_workspace"`, and the two remaining fields identify the rule and workspace. Since the call is idempotent, a repeated request returns the existing enablement rather than a new one.